**Q: Our workspace uses Enterprise Frontier Safeguards with our own storage. So the prompts and responses from our Claude Managed Agents sessions fall under EFS as well, right?**

No. Anthropic stores the data for each Claude Managed Agents session, and that data includes the session's prompts and responses. Enterprise Frontier Safeguards (EFS), the Claude Platform option that lets you bring your own storage and do your own review, doesn't cover it.

Being able to run sessions in an EFS workspace and having EFS cover their data are separate matters. Even when a workspace qualifies to run sessions, Anthropic stores the session data and it stays outside EFS coverage.